Hugo, a grant writer at a charity, made his own add-on called `proposal-helper`. One day its custom instructions stopped taking effect, and Claude followed the charity's standard version. The charity runs Claude Desktop as a third-party (3P) deployment and had distributed a plugin with the same name.

A name clash caused it. Claude Desktop v7.37095.0 (2026-11-24) changed Cowork and Chat in third-party deployments: when a plugin in the system `org-plugins` directory and a person's own plugin have the same name, the app loads only the plugin in the `org-plugins` directory.

Because the rule turns on matching names, Hugo should check his plugin's name against those in `org-plugins` and choose a different one. Administrators who add a plugin to that directory can expect it to load in place of any same-named personal plugin in Cowork and Chat.